**Q: I've got a small script in mind that pulls webinar stats from the Zoom dashboard: which webinars ran, who attended, what was shared. What scopes am I looking at?**

The Zoom plugin in Anthropic's knowledge-work-plugins repository answers this in its granular OAuth scopes reference, a file that pairs Zoom API endpoints with their scopes. List webinars takes `dashboard:read:list_webinars`, and Get webinar details takes `dashboard:read:webinar`. The endpoint named Get webinar participants uses `dashboard:read:list_webinar_participants`, so its scope says "list" although the endpoint name says "Get". Get webinar sharing/recording details uses `dashboard:read:webinar_sharing`. All four are listed with an `:admin` and a `:master` suffix, as in `dashboard:read:webinar_sharing:admin` and `dashboard:read:webinar_sharing:master`.